**A photo lookup tool that fails once code calls it**

Answering Claude's running code with an image block gets the result rejected, and a document block or any other non-text block meets the same outcome. Only two forms pass: a plain string, or `text` blocks. This is the text-only content rule of programmatic tool calling on the Claude API, the feature in which Claude writes code that invokes tools inside a code execution container (tool version `code_execution_20260120` or later). It governs the `content` field of each `tool_result` that answers one of those calls.